Mira runs a small robotics lab and keeps agent sessions on machines that her team owns. While reading network logs from one of those machines, she notices a repeated GET request and wants to know what it asks for.

The request is the Claude API's beta Poll for Work endpoint, `GET /v1/environments/{environment_id}/work/poll`. It long polls the queue of a self-hosted sandbox environment for work items. The one path parameter, `environment_id`, is a string that names which environment's queue is being checked, so Mira can tell from the URL which of her environments the machine serves.

The traffic is expected. The pre-built environment worker in the SDKs and CLI calls this endpoint automatically to orchestrate sessions, and Mira does not need to call it herself.